**Q: What does `slack_channel_set_up_settings_refused` tell me? I can't see from the name which setting caused it.**

It tells you that the refused request also set the Slack channel up. In the Claude Tag API (beta, Claude Enterprise organizations only), both a reply mode refusal and a restricted runner pool refusal carry this `error_code` when a setup was part of the request. A restricted pool is a self-hosted runner pool that only some members may use.

The two refusals look different when no setup happened:

| Refused over | Response without a setup |
| --- | --- |
| `reply_mode` | `400` with no `error_code` |
| A restricted pool | `400` with `runner_pool_restricted` |

So when you see the setup code, review both the `reply_mode` and the `environment_id` that you sent.